Bundles are how Claude Tag (Claude working in Slack) packages tool access: each Claude Tag Bundle is a named set of access to your tools. The Claude Tag API, a beta for Claude Enterprise organizations, attaches a Bundle to either a Slack channel or a Slack workspace. It can also edit what the Bundle contains, namely its instructions, GitHub repositories, loaded plugins, service credentials, and allowed or blocked domains.